**Q: I work in finance and keep seeing "Claude for Financial Services" on GitHub. What is it, and which parts of the industry does it cover?**

Claude for Financial Services is Anthropic's GitHub repository `anthropics/financial-services`. It supplies three kinds of material: reference agents, skills and data connectors. These target four areas, which the repository's README describes as the financial-services workflows Anthropic sees most: investment banking, equity research, private equity and wealth management. The agents are named for the workflows they run, such as the Pitch Agent or the GL Reconciler. The skills hold domain methods that Claude draws on when relevant, and the connectors link Claude to a firm's data.